The operations director of a hotel group wants an AI agent to work with the maintenance-ticket system that her staff use every day. That system runs on the company's own network, and she would like it to stay there. She asks her IT lead whether the agent can get to it where it is.

Her IT lead points to MCP tunnels, a research preview announced in the Claude changelog on May 19, 2026. According to Anthropic, tunnels let agents reach internal systems while those services stay within the enterprise boundary. This works because a tunnel connects Claude to an MCP server inside the private network with no inbound ports opened and no exposure to the public internet. The ticket system would need to be reachable through such an MCP server, and the group, on an API account, would need to request access to the preview.